**`createStreaming`: return type and packages**

`createStreaming` is how the Anthropic Java SDK streams from the Messages API. It is called on `client.messages()` and gives back a `StreamResponse<RawMessageStreamEvent>`, which is opened in a try-with-resources statement. The two types come from different packages: `StreamResponse` from `com.anthropic.core.http`, and `RawMessageStreamEvent` from `com.anthropic.models.messages`.

```java
import com.anthropic.core.http.StreamResponse;
import com.anthropic.models.messages.RawMessageStreamEvent;

try (StreamResponse<RawMessageStreamEvent> streamResponse = client.messages().createStreaming(params)) {
    // read streamResponse.stream() here
}
```